**I'm new to Claude Code. Do I have to hand-write the markdown file myself to get a custom slash command?**

You don't. A custom slash command is a saved prompt kept as a markdown file in `.claude/commands/`, and Anthropic's CLAUDE.md guide (November 25, 2025) says you can ask Claude to create one. Its example request is:

```text
Create a custom slash command called /performance-optimization that analyzes code for database query issues, algorithm efficiency, memory management, and caching opportunities.
```

According to the guide, Claude writes the markdown file to `.claude/commands/performance-optimization.md`, and the command is available immediately.